Tomás runs a small landscaping business on the Claude Max plan. He has been taking screenshots of his Claude Duet chats and the tasks he scheduled there, so that he has a record on his laptop. The screenshots are unnecessary: on the Pro, Max, and Ultra plans, a Claude data export includes the user's Claude Duet chats, working notes, and scheduled tasks. It does not include his files, which he has to keep separately.

The same export also contains his saved monthly recaps, with some exceptions. The Claude Help Center article "See your monthly recap" covers those under "Is my recap in my data export?" To request the export, Tomás goes to Settings > Privacy on the Claude web app or Claude Desktop, clicks "Export data", and waits for the emailed download link.